The `output-300k-2026-03-24` beta header applies to nine Claude models on the Message Batches API, where it allows up to 300k output tokens. Five are Opus models: Claude Opus 4.6, Claude Opus 4.7, Claude Opus 4.8, Claude Opus 5, and Claude Opus 5.5. Three are Sonnet models: Claude Sonnet 4.6, Claude Sonnet 5, and Claude Sonnet 5.5. The ninth is Claude Haiku 5.5.